**Cloud platforms and address restrictions**

Requests to Claude in Microsoft Foundry, Claude Models on Google Cloud, Claude Platform on AWS, or Claude in Amazon Bedrock aren't compared with the trusted ranges that an organization sets in the Claude Console. Claude Platform on AWS is excluded despite sharing the Claude Platform name. All four are stated limitations of the Claude Platform IP allowlist, the beta feature that limits where covered requests can come from.